**Removing the blocking call from MCP task polling**

Clients of the experimental `2025-11-25` MCP tasks could be left waiting on one call until an entire operation finished. The redesigned Tasks extension for the Model Context Protocol drops that call, `tasks/result`, altogether. Following a task, the handle a server returns in place of a final result, now runs through two methods: `tasks/get` and the newly added `tasks/update`. The proposal that makes this consolidation is SEP-2663, created on 2026-04-27; changes after its finalization appear only in the current specification.